Tool arguments in a streamed Claude Messages API response reach the client in pieces. A piece may be an empty string, or it may cut a word in two, as when "Francisco" arrives as ` Francisc` and then `o,`. Joining all pieces in order rebuilds the complete JSON, such as `{"location": "San Francisco, CA"}`. Each piece is the `partial_json` value of a `content_block_delta` event whose delta type is `input_json_delta`:

```sse
event: content_block_delta
data: {"type":"content_block_delta","index":1,"delta":{"type":"input_json_delta","partial_json":" Francisc"}}
```